The trademark policy in SEP-2133, the Model Context Protocol (MCP) extensions proposal created 2025-01-21, covers names used in extensions. Putting an MCP trademark in an extension identifier, the unique `{vendor-prefix}/{extension-name}` string, grants no trademark rights. Third parties may not use "MCP", "Model Context Protocol" or confusingly similar marks in ways that imply endorsement or affiliation. MCP also makes no judgment about whether terms used in extensions are valid trademarks.